Getting a Ruby script ready to call the Claude API takes two `bundle` commands and one line of code. Run `bundle init` to set up the project, and follow it with `bundle add anthropic`. A file named `quickstart.rb` is later launched with `bundle exec ruby quickstart.rb`. The same word appears in the install command and in the require line, because the Anthropic Ruby SDK ships as a gem called `anthropic`.

```ruby
require "anthropic"

client = Anthropic::Client.new
```